An infrastructure scripting agent has always worked alone, apart from asking a stronger model to review its plans. Its developer upgrades the multi-agent type and tries to keep it solo by forbidding self-defined helpers while listing none. The request comes back with a 400 error.

Claude Managed Agents (beta) rejects that combination: a request fails if it disables `subagents.inline_agents`, the setting that lets an agent define subagents itself, and also lists no agents. For an agent with an advisor (a model consulted for guidance) and no subagents, the move from `coordinator` to `multiagent_20261001` should disable `subagents` as a whole, which keeps delegation off:

```json
{
  "multiagent": {
    "type": "multiagent_20261001",
    "subagents": {"type": "disabled"},
    "workflows": {"type": "disabled"},
    "advisor": {"type": "enabled", "model": "claude-opus-5-6"}
  }
}
```

The `workflows` line is a separate choice. Left out of the move, it defaults to enabled and lets the agent start workflow runs.